**Q: I'm writing a validator for `messages` arrays before they go to the Claude API. Which positions are legal for a `role: "system"` entry?**

Such an entry is a mid-conversation system message, available only on models that support it. Your validator needs three rules:

1. It cannot be `messages[0]`.
2. It must follow a user message, or an `assistant` message that ends in server-tool use.
3. It must be the last entry in `messages`, or be followed by an `assistant` turn.

The order user, system passes, and so does user, system, assistant. The order user, system, user breaks rule 3. In the TypeScript SDK, a valid array looks like this:

```typescript
messages: [
  { role: "user", content: "Summarize the key points" },
  { role: "system", content: "Answer in bullet points." },
],
```

Unsupported models return a 400 regardless of position.